`budget.limit.max_list_cost.currency` is a required string in the Anthropic Terraform provider's `anthropic_beta_deployment` resource. It holds an uppercase ISO-4217 currency code for the cap on a session's list cost. "USD" is the only currency currently supported. The set of accepted codes is closed, and it grows only when a new currency is priced. In the example, the `amount` is in cents and equals $25.00.

```terraform
max_list_cost = {
  currency = "USD"
  amount   = "2500"
}
```